**Message threads and the MCP connector: supported platforms**

Message threads, which use the beta value `message-threads-2026-08-12`, are in beta on the first-party Claude API, Claude Platform on AWS and Microsoft Foundry. The MCP connector is in beta on those same three platforms. Amazon Bedrock and Google Cloud Vertex AI support neither one. Combining server-side `fallbacks` with a message thread is documented for the Claude API only.